# Real Tables and Text Imitations on a PowerPoint Slide

Rows and columns can reach a slide as a table object or as text made to look like one. The PowerPoint XML Reference in the pitch-deck skill of Anthropic's Pitch Agent, part of the anthropics/financial-services repository, accepts only the first and describes how to tell them apart.

| Aspect | Actual table object | Text imitation |
|---|---|---|
| Column alignment | Perfect, regardless of content length | Misaligns when content length varies |
| Separation of values | Consistent cell borders | Visible pipe characters, or tab characters (`\t`) for spacing |
| Construction | Selecting it selects all cells as a unit | May be multiple text boxes arranged to look like a table |

In OOXML, the XML format of PowerPoint files, the real table is an `<a:tbl>` element. It begins with `<a:tblPr firstRow="1" bandRow="1">`, which contains an `<a:tableStyleId>`. An `<a:tblGrid>` then declares every column's width in EMUs, the format's length unit, before the row definitions begin:

```xml
<a:tblGrid>
  <a:gridCol w="2000000"/>  <!-- Source column - width in EMUs -->
  <a:gridCol w="1200000"/>  <!-- 2024 Size column -->
  <a:gridCol w="1200000"/>  <!-- CAGR column -->
  <a:gridCol w="1200000"/>  <!-- 2030 Projection column -->
</a:tblGrid>
```

Values spaced with `|` or tabs are only text. According to the reference, such "tables" cannot be edited by the person who receives the deck, they lose alignment when fonts change, and they signal amateur work. On those grounds it finds no acceptable use case for tabular data separated by pipes or tabs in a pitch deck.